**Allowing more tool rounds in the Rust MCP client**

Some workflows need more back-and-forth between Claude and an MCP (Model Context Protocol) server's tools than one query is allowed. The Rust client from the MCP "Build an MCP client" tutorial limits those rounds with the `MAX_TOOL_TURNS` constant, and increasing it gives longer workflows room to continue. A query that has run into the limit is identified by the output `[Stopped after 10 tool-use turns]`.